An async tool loop on the Claude Messages API is application code that answers slow tool calls with `status: "running"` and sends their results later. It has to handle two ways in which Claude waits for a result: calling the `wait` tool, or ending its turn. In particular, the loop must keep going when Claude ends its turn while a call is running. A loop that stops at that point never sends the call's result.